**Four beliefs about speeding up Claude API applications that do not hold**

**"You cannot learn anything without a benchmark run."** There are three ways to find where the time goes, and two are unbilled. The application's timing logs come first and its code comes second. A timed baseline run is third; it alone spends API money, so it needs approval before it starts.

**"Timing code can go anywhere in the application."** Added instrumentation has a defined home. It belongs in the runner for the project's eval, the test that checks whether answer quality held. For an application that has no logging of its own, the timing code is placed behind a flag.

**"Streaming makes every caller faster."** Streaming sends a response progressively as it is generated, and what it mostly shortens is the wait that people feel. Its effect on total time is smaller. Consider a service that classifies incoming tickets through the Claude API and writes the labels to a database: no person sees the response arriving, so streaming is not a change to raise for that caller.

**"A thorough plan lists every optimization."** A latency lever is a change that may shorten the wait, and on a given workload most levers are not worth trying. The useful ones are those aimed at the place where that workload waits. If a long prompt is read again on every call, prompt caching is the match, although on a short prompt the gain in seconds can be too small to see. If thinking is most of the output, lower effort is the candidate. A short list that gives a reason for each entry is better than a complete one.